**Hi all! I'm putting together a spreadsheet of our Claude Enterprise connectors: on or off, restricted tools, who set them up, and role permissions. How many endpoints is that?**

Two. `GET /v1/organizations/connectors` lists your organization's connectors, including any that Anthropic added, and shows whether each is on, which tools it restricts and who added it. Role permissions come from `GET /v1/organizations/connectors/{connector_id}/rbac_roles`, which reports what each custom role allows on one connector, identified by its `id`. Wherever a Connectors API entry names a member, it carries that member's user ID, name and email address. Both calls need the `anthropic-beta: ce-connectors-2026-09-16` header. The Connectors API is in beta, and organizations with HIPAA readiness enabled can't use it.